Priya's student group does all its editing in Google Slides, but she drafted their presentation with Claude. She was about to rebuild it slide by slide with copy and paste.

Claude Slides, the feature that produced her deck in a conversation with Claude, can send it to Google Slides directly, provided she has connected Google Drive to Claude. With that connection in place, she opens Share, chooses Export, and picks Google Slides under Send to. An editable copy of the deck lands in her Google Drive, where she can keep working on it in the tool her group prefers. If she hasn't connected Google Drive yet, that step comes first, since the export is available only once the connection exists.